**Lower total latency from independent hooks**

Total latency drops when several Claude Code hooks run at the same time, and the plugin-dev toolkit's documentation states that hooks do run in parallel. The design consequence is that no hook should rely on another. In an example on the `PreToolUse` event matching `"Write"`, the command hooks `bash check-size.sh` and `bash check-path.sh` each have a timeout of 2, and a prompt hook reading "Check content safety" has a timeout of 10. Each is marked independent. The guidance appears as "Parallel Execution Optimization" in the hook-development skill's "Advanced Hook Use Cases" reference.